**Q: Legal asked what we're representing to Anthropic each time an engineer marks a customer as EFS eligible. What do I tell them?**

Tell them that each mark makes two statements. First, you established the customer's eligibility in the way the Enterprise Frontier Safeguards (EFS) terms require. Second, you hold the required records. Anthropic might audit those records.

In practice, the eligibility check and the records need to exist before anyone marks the customer's user profile, whether the mark is made in the Claude Console or through the API. Each mark speaks for one customer only, and it isn't an approval: Anthropic still decides and can decline.